**Q: One of my calls to Claude in Microsoft Foundry misbehaved and I'm about to open a support ticket. I saved the `request-id`. That should be all they need, right?**

Send a second value with it. Foundry puts request identifiers in the HTTP response headers for debugging and tracing, and support asks for both `request-id` and `apim-request-id`. The second one is the Azure API Management identifier.

Supplying the pair helps the teams find your request quickly and investigate it across Anthropic's systems and Azure's. Both values come from the response headers of the call in question, so read them there and include the two together when you contact support.